To find which OAuth permission string goes with a Zoom Contact Center API endpoint, look for a scope shaped like `contact_center:<action>:<resource>:admin`, such as `contact_center:write:sms:admin`. For recordings, regions, reports, roles, routing profiles, SMS and skills, four actions appear: read, write, update and delete, although update is written `udpate` in a single Regions entry. These endpoint-to-scope mappings, taken from developers.zoom.us, are collected in `granular-scopes.md`, a reference file of the partner-built Zoom plugin for Claude in Anthropic's knowledge-work-plugins repository on GitHub.